Hebbia's applied AI research team, led by Adithya Ramanathan, is responsible for keeping the finance platform's answers accurate at scale. According to a claude.com article dated July 13, 2026, the team runs every new model through Hebbia's finance-specific benchmark, head to head against the model it would replace. The benchmark is built to be hard on purpose, and the team expands what it measures with each release to keep pace as models improve.